**Still running Claude Opus 5 through Google Cloud. Do I get refusal categories there, or must I upgrade or move first?**

You can stay put. Refusal categories, the values that say why Claude declined a request, are stable on both the Anthropic managed and the Google managed versions of Claude Models on Google Cloud. They are equally stable on the Claude API, Claude Platform on AWS, Amazon Bedrock, Amazon Bedrock (bedrock-runtime), and Microsoft Foundry.

Claude Opus 5 is a supported model. The full list:

- Claude Opus 5.6, 5.5, and 5
- Claude Sonnet 5.6 and 5.5
- Claude Haiku 5.5
- Claude Fable 5.2, 5.1, and 5
- Claude Mythos 5.2, 5.1, and 5

Which categories appear varies by model. Claude Opus 5 has fewer than Claude Opus 5.5.